**Besides a summary I write myself, what else invalidates thinking in turns I keep?**

Three more cases fail the prefix check, which is the test that Claude models with preserved thinking (Claude Fable 5.1 is one) run on returned thinking blocks against the conversation that produced them:

- Turns you keep by pausing after compaction at a token threshold.
- Turns Claude produced while your own code was summarizing in the background.
- Turns that remain after you cut the history.

The first case is easy to miss, since it involves compaction, yet thinking in turns kept through that pause fails too. For all three, strip the `thinking` and `redacted_thinking` blocks from those turns, or set `thinking.block_binding.prefix_mismatch_behavior` to `"drop_block"` on each request that carries them. That setting needs the `thinking-binding-controls-2026-08-01` beta header.